**Hovering without clicking**

Hovering over a point without clicking is the only purpose the Claude beta Messages API gives for moving the cursor on its own in the computer toolset. When a click is the goal, the guidance is to call a click action directly instead. A hover needs a target written as two numbers, the pixel distance from the left edge followed by the distance from the top edge:

```
coordinate: array of number   (minItems: 2, maxItems: 2)
```

The action in question is `mouse_move`, and its input type is `BetaComputerMouseMoveInput`.